An executive assistant has received a research report on AI coding tools and must decide who on the leadership team should read it before a budget meeting. The engineering chief is an obvious choice, but he is unsure about the finance director.

She belongs on the list. The IDC Business Value Solution Brief for Claude Code, which Anthropic sponsored and described on December 3, 2026, was written for technology, engineering, and finance leaders. It addresses two decisions that they face: where agentic coding, meaning development with coding agents like Claude Code, fits in their organization, and what to measure as they adopt it. The study draws on four U.S. organizations and estimates impact in developer time savings, software delivery speed, and code modernization. He can circulate the report snapshot or request the full report through the form on Anthropic's article.